The address `mcp.basicdocs.app` is where the connection called Basicdocs connects. That connection comes packaged with six components: `basicdocs-forms` for government forms, `basicdocs-freelancer-us` for IRS forms for freelancers and contractors paid by US clients, `basicdocs-documents` for invoices, résumés and similar PDFs, `basicdocs-merge-pdf` for joining PDFs, `basicdocs-moving` for the first steps after moving, and `basicdocs-digital-nomad-visa` for remote workers. All of them are included in the Basic Docs plugin listed on the Claude marketplace.